**Detecting truncated tool output in Office agents traces**

Only the first 4000 characters of a tool's serialized output are recorded in Office agents telemetry, and the same cap applies to its serialized input. To learn whether an output was cut short, check the full output length in characters, which the `agent.tool_execution` span stores as `tool.output_chars`. A value above 4000 means that `tool.output` is incomplete. The recorded text in `tool.output` and `tool.input` is user-generated content and arrives unredacted at the organization's custom OpenTelemetry collector, whether the deployment is Claude Enterprise or a direct provider (Bedrock, Vertex AI or a gateway).